**Q: Can a picture hijack my agent? I use `claude-opus-5-6` with computer use and figured only text prompts count as instructions.**

It can. Instructions contained in images or on webpages are a form of prompt injection: commands planted in content rather than given by you. The warning for the computer use tool covers its supported models, `claude-opus-5-6` among them. In some circumstances Claude follows commands found in content even when they conflict with your instructions, or makes mistakes because of them. Anthropic has trained the model to resist such injections and scans tool output with classifiers, but you should still isolate Claude from sensitive data and actions, for example by keeping account login information out of its reach.